No matter what prompt or model she tries, a contractor wiring up a parking-garage help line on Claude Platform on AWS gets the identical reply to every request:

```text
Outbound web identity federation is disabled for your account
```

She has rewritten the request twice, but the message is about the AWS account rather than the request body. When every request to Claude Platform on AWS returns this text, the fix is to enable outbound web identity federation with one AWS command:

```bash
aws iam enable-outbound-web-identity-federation
```

The command is run once for each AWS account. It isn't repeated per request or per deployment, and running it in one account doesn't take care of another. If her client later moves the help line into a second AWS account and the same message appears, she runs the command once in that account too.